**Q: Our plugin usage report has a row called `third-party`. Nobody here installed anything with that name, so I assume it's all outside vendors' plugins?**

That assumption is wrong on both counts. In the Claude API's Get Plugin Usage endpoint (`GET /v1/organizations/analytics/plugins`), the `plugin_name` value `third-party` isn't a plugin, and it isn't limited to outside vendors. It is an aggregate bucket for plugin activity where the reporting client did not provide a plugin name, and that activity can come from any surface the endpoint covers: Claude Code, Cowork, or Chat and Cowork unified.

Your organization's own plugins can therefore contribute in two places, to their own named rows and to the `third-party` bucket. A plugin's named row may not hold all of its activity.